"What exactly does the role need to be allowed to do?" The question comes from an administrator helping with a meeting-notes summarizer on EC2, which is meant to prove its AWS identity to Claude.

The summarizer uses Workload Identity Federation: it asks AWS STS for a signed OIDC token through `GetWebIdentityToken` and exchanges that token to authenticate to the Claude API. Requesting the token takes a policy with a single action, `sts:GetWebIdentityToken`, allowed on all resources:

```json
{
  "Version": "2012-10-17",
  "Statement": [
    {
      "Effect": "Allow",
      "Action": ["sts:GetWebIdentityToken"],
      "Resource": "*"
    }
  ]
}
```

The administrator attaches it to the IAM role that the EC2 instance runs as. A Lambda function or an ECS task gets the same policy on its own role. Separately, outbound web identity federation must be enabled for the AWS account, since that flag is off by default.